A reviewer agent that should summarize pull requests in the team's format needs two things in an `ant apply` project (`ant` CLI 1.30.0 or later). First, the Claude API agent's file in `agents/` points at the skill's directory by relative path:

```yaml
skills:
  - ../skills/pr-summary
```

Second, that directory holds the instructions in Markdown, under frontmatter such as `name: pr-summary` and `description: Summarize a pull request's changes and risks in the team's review format.` The file with this content is `SKILL.md`, placed at the directory's root.